A product security engineer realizes that one project's regular scans have stopped appearing, and she needs to learn what happened to the project. The Compliance API feed, `GET /v1/compliance/activities`, has an activity type for changes to a Claude Code Security scan project: `claude_code_security_scan_project_updated`. It is recorded when a project is archived, unarchived, created, or migrated to a new product experience. It is also recorded when a user pauses the project's scheduled scanning, unpauses it, lifts a billing pause on it, or changes the project's settings. By filtering on this type and matching `scan_project_id`, she can see whether the project was archived or its scheduled scanning was paused, and `actor` shows who or what was responsible.

```
GET /v1/compliance/activities?activity_types[]=claude_code_security_scan_project_updated
```